**`gradle init` for a Kotlin MCP server project**

`gradle init` initializes the project for a Kotlin Model Context Protocol (MCP) server. Run it inside a new directory, then select **Application** as the project type and **Kotlin** as the programming language.

macOS/Linux:

```bash
mkdir weather
cd weather
gradle init
```

Windows:

```powershell
md weather
cd weather
gradle init
```

The IntelliJ IDEA project wizard is an alternative way to create the Kotlin application.